A developer who maintains a restaurant reservation server for the Model Context Protocol (MCP) has always pictured the traffic as one-way: his server supplies context, and the client consumes it. When his tool needs an answer from the diner, he returns text asking the model to relay a question, then hopes the answer comes back.

MCP clients do more than use the context that servers provide. A client, the component that a host application creates to communicate with one server, can also provide features to that server. These client features let server authors build richer interactions.

Elicitation is the one that fits his case. It lets a server request specific information from the user during an interaction. In protocol version 2026-07-28, clients declare the elicitation modes they support in the `elicitation` capability of each request, and his server must not use any other mode.